**Q: Which Haiku versions can I use with Claude Code, and what exactly do I type to get them?**

Two Haiku models are supported in Claude Code: Haiku 5.5 and Haiku 4.5. The model ID for Haiku 5.5 is `claude-haiku-5-5`, and the one for Haiku 4.5 is `claude-haiku-4-5-20251001`, which ends in a date. To start a terminal session on either one, pass the ID to the `--model` flag:

```
claude --model claude-haiku-5-5
claude --model claude-haiku-4-5-20251001
```

Each command sets the model for that session only. For a lasting default in the terminal, put the ID in the `ANTHROPIC_MODEL` environment variable in your shell config file.